A recipe-planning product passes most Claude costs on to the catering companies that use it, but covers onboarding suggestions itself. The developer wonders whether those free calls must also move to the SDK's beta client.

They can stay where they are. Under Linked billing, a Claude Platform OAuth beta feature on the Claude API, only requests that send `billing_policy` need the `user-profiles-billing-2026-10-01` beta header. A call that omits `billing_policy` is paid by the operator, meaning the product's own organization, and for it the header is optional. The Python SDK's regular Messages method works, with the caterer's user profile ID still attached so that usage counts on that profile:

```python
client = anthropic.Anthropic()

message = client.messages.create(
    model="claude-opus-5-6",
    max_tokens=1024,
    messages=[{"role": "user", "content": "Hello, Claude"}],
    user_profile_id="uprof_01HV9Z",
)
```

An organization that Anthropic has limited to billing customers can't use this form and gets `linked_billing_required`.